**Comparison: what subpoena-triage supplies and what it leaves to counsel**

Anthropic's claude-for-legal repository includes a litigation-legal plugin for in-house litigation counsel, and its `subpoena-triage` skill handles the first read of a subpoena served on the company. Three of the skill's declared limits follow the same pattern: the skill contributes up to a point and then passes the question on.

| Topic | What the skill does | What the skill does not do |
|---|---|---|
| Motion to quash (a request to have the subpoena set aside) | Surfaces the option | Move to quash |
| Governing rule | Produces the operative rule for this subpoena through its Step 0 research, and flags it for counsel verification | Independently confirm currency or local variants, or validate rules across jurisdictions |
| Grand jury subpoena | Escalates it | Handle it |

The reasons differ from row to row. A motion to quash is legal work that requires jurisdiction-specific analysis, so the skill goes no further than raising it as a possibility.

For the governing rule, the gap is one of verification. Step 0 is the skill's rule research, and it yields the rule that applies to the subpoena at hand. Whether that rule is still current, and whether a local variant changes it, is something the skill does not check independently. Counsel should verify the rule before anyone acts on it.

Grand jury subpoenas are the firmest boundary of the three, because they fall outside the triage scope altogether. Once a subpoena is classified as grand jury, the skill stops, flags it for escalation and does not proceed with standard triage.